Marta runs operations at a forty-person architecture firm that has just opened a Claude Team plan account. Her managing partner asks a blunt question: once staff start typing project notes into Claude, who is formally in charge of that material, the firm or Anthropic?

The firm is. A Team plan, like an Enterprise plan, is a Claude for Work account, and Anthropic's Commercial Terms of Service make the commercial customer that creates such an account the "Controller" of whatever data its Users submit. Controller names the party that keeps control of the data and instructs how it may be used. Marta can therefore tell the partner that the firm holds the Controller role for its staff's submissions. This answer applies to the commercial Team and Enterprise plans; personal Claude Free, Pro and Max accounts are consumer products and are dealt with separately.